Hannah is writing a thin HTTP wrapper for an internal admin dashboard at a university lab. One function fetches a bot identity from the Claude API, and she must decide which request headers the function should let callers set.

The endpoint is Get Service Account, `GET /v1/organizations/service_accounts/{service_account_id}`, which retrieves a service account (a named non-human identity in the organization) by ID. It accepts two optional headers: `anthropic-version`, a string, and `anthropic-beta`, an array of AnthropicBeta values. Her wrapper can treat both as optional arguments. This call sets the version header only:

```bash
curl https://api.anthropic.com/v1/organizations/service_accounts/$SERVICE_ACCOUNT_ID \
    -H 'anthropic-version: 2026-10-21' \
    -H "Authorization: Bearer $ANTHROPIC_API_KEY"
```

Authentication is not optional. The bearer value must be an OAuth access token with the `org:admin` scope, and an Admin API key is not accepted.